**Review notes: an evaluation plan for a Claude ticket classifier**

These comments draw on the Claude Cookbook's "Retrieval augmented generation" guide (July 2, 2024), whose recorded evaluation paired Claude 3 Haiku as answer generator with Claude 3.5 Sonnet as LLM judge.

**1. The plan starts by rewriting the prompt.** A reference answer in the guide's evaluation set lists what should come before prompt improvement: clear success criteria, empirical ways to test against them, and a first draft prompt. The plan has only the draft, so please add the criteria and the tests.

**2. "Fast and cheap" is not a criterion.** Name the metrics. The guide's reference answers identify 95th percentile response time and average cost per classification as key ones for ticket classification. For a sense of the format, one routing example reported 89.01% accuracy, a 95th percentile response time of 1.61 seconds and $0.0004 per request.

**3. Keep metric names exact and check for unfilled values.** In the guide's summary-indexing run, Claude 3.5 Sonnet failed a generated answer containing `[RESULT_ACCURACY]`, `[RESULT_COST]` and `[RESULT_RESPONSE_TIME]` in place of real numbers. The same answer said "average time" where the reference had "95th percentile response time", and "total cost" where it had "cost per request routing".

**4. The plan assumes that judge output always parses.** If the judge returns its verdict as XML, allow for failures. That same run logged `XML parsing error: mismatched tag` on a question where the judge's explanation quoted literal `<thinking>` and `<answer>` tags. The evaluation logged the error and moved on to the next question. State in the plan how the harness should handle an unparseable verdict.